**Q: Is it true we should document what our legacy code does before deciding what the modernized version should be?**

Yes, Anthropic's guide "How to prepare for AI-driven code modernization projects" says that understanding the current system is often a good first step in defining the target, which is the end state of the modernization. Extracting what the old code actually does and creating an inventory of current behavior makes it easy to decide whether parts should be changed or dropped. That decision in turn settles whether the project is a transform (a cross-stack rewrite that keeps behavior fixed) or a reimagine (a greenfield rebuild with modified behavior). According to the authors, the exercise also often reveals business logic and edge cases that were previously unknown.